A biotech project manager has to send a statistician the enrollment numbers and send a clinical lead the safety and operations text. After the latest drafting session he sees a folder of similarly named files and cannot tell which are new.

In the clinical-trial-protocol skill from Anthropic's anthropics/life-sciences repository, the Step 4 subskill (`04-protocol-operations.md`) creates two files:

- `waypoints/04_protocol_operations.md` holds Sections 8-11 of the protocol.
- `waypoints/02_sample_size_calculation.json` holds the sample size calculation results.

The statistician needs the JSON file, and the clinical lead needs the Markdown file. Despite its `02_` prefix, the sample size file is a Step 4 output.

Step 4 also updates two existing files, `waypoints/02_protocol_metadata.json` and `waypoints/intervention_metadata.json`, to mark step 4 complete. The foundation and intervention files come from earlier steps.